`Enter` and `→` attach to the selected session in Claude Code agent view, replacing the list with the full conversation; `Enter` instead submits the input's text when that text isn't a filter. `Space` opens or closes the selected session's peek panel, where you check on it and reply. `Alt+1` through `Alt+9` attach to session 1–9 in the focused session's directory, and `?` shows shortcuts in context. `Ctrl+Enter` dispatches a prompt and attaches immediately, but only in terminals where the `?` overlay lists `ctrl+enter to start and open`. Agent view is in research preview, and its shortcuts may change.